**Q: I run social for a small team. My understanding is that the draft-content skill in Anthropic's marketing plugin writes one generic post with a dozen hashtags that I paste everywhere. Is that how it works?**

A: It isn't. The skill, found in the anthropics/knowledge-work-plugins repository, has you specify the platform: LinkedIn, Twitter/X, Instagram or Facebook. It then calls for a format and length appropriate to that platform. The hashtag count is lower than you expect, at 3-5 relevant suggestions. A social post should also put a hook in the first line, include a call to action or a prompt for engagement, and use emoji in a way that suits both the brand and the platform.